Calling the Zoom MCP tool `search_meetings` requires the app to carry the scope `meeting:read:search`, while viewing a meeting's assets through `get_meeting_assets` requires `meeting:read:assets`. Semantic MCP search, which spans Zoom Meeting, Zoom Chat and Zoom Doc, depends on a different scope from the AI Companion product area, `ai_companion:read:search`. The Zoom plugin's OAuth setup guide lists these mappings so that the scopes can be added for the tools you want to use.